A user asks how to sort a list of dictionaries by key, and the application wants Claude Opus 5.6 to reply with the focus of a Python specialist. With the Anthropic Python SDK, the question becomes an entry in `messages` with `"role": "user"`. The description of the assistant is kept out of that list and passed through the separate `system` parameter, which holds the system prompt.

```python
client = anthropic.Anthropic()

message = client.messages.create(
    model="claude-opus-5-6",
    max_tokens=1024,
    system="You are a helpful coding assistant specializing in Python.",
    messages=[
        {"role": "user", "content": "How do I sort a list of dictionaries by key?"}
    ],
)

print(message.content)
```